**How to start managing Claude Enterprise spend limits by API**

The spend limit features of the Claude Enterprise Admin API are open to Claude Enterprise organizations. Getting started takes one setup step, which belongs to the organization's Primary Owner, followed by the admin work itself.

1. **Confirm the account type.** The organization must be on Claude Enterprise.
2. **Have the Primary Owner create a key.** The Primary Owner creates an Admin API key with the spend limits scopes. Scopes are the permissions attached to the key.
3. **Check a member's position.** With the key, an admin can read a member's effective limit (the limit that applies to them), where that limit comes from, and how much the member has spent so far this month.
4. **Adjust one member if needed.** Set a per-user override to give that member their own limit, or clear an existing override.
5. **Handle requests for more.** Approve or deny the increase requests that members make for higher limits.
6. **Connect approval tooling.** Since approvals and denials go through the Admin API, an organization's own approval tools can be linked to these decisions.

Steps 3 through 5 can be repeated for any member of the organization.